The tunnel client's connection to Anthropic is point of failure number one when a request through a Claude Enterprise MCP tunnel fails. How you check it depends on the deployment. With Helm, confirm that each pod is Ready, a state that takes at least one connection. With Docker Compose, run the `doctor` command given in "The tunnel client never connects" and follow the case for its result, even when the result is a pass. Research preview tunnels need release 3.0.0 or later.